**How many evidence checklist templates does the claude-for-legal investigation skill ship with, and how long are they?**

Four. The internal-investigation skill in the employment-legal plugin of Anthropic's claude-for-legal repository provides sources checklists, which list the evidence to gather, for HR investigations (harassment, discrimination, retaliation), financial misconduct, executive misconduct and whistleblower matters. The HR, financial and executive templates have 11 items each, and the whistleblower template has 10.

Every item has the same shape: an `id`, a `source` description, a `status` that begins as `open`, and a `notes` field. The first HR item shows it:

```yaml
sources:
  - id: 1
    source: "Complainant interview"
    status: open
    notes: ""
```

Claude chooses the template according to the investigation type given at intake.